**Q: Methods and paths for poll, ack and heartbeat on Claude API environment work items?**

In the Claude API's beta Environments Work endpoints, they are:

```
GET  /v1/environments/{environment_id}/work/poll
POST /v1/environments/{environment_id}/work/{work_id}/ack
POST /v1/environments/{environment_id}/work/{work_id}/heartbeat
```

The first is Poll for Work, the second is Acknowledge Work and the third is Record Heartbeat. Poll for Work is a GET whose path takes only the `environment_id`. The other two are POST requests that also name a specific work item through `work_id`. The pre-built environment worker in the SDKs and CLI calls all three automatically for sessions with self-hosted sandbox environments, so you do not need to invoke them directly.